`requests.cpu` and `limits.memory` are the two values to set when you size a self-hosted Claude Managed Agents server on Kubernetes for heavy use of dynamic workflows (beta), where agent-written scripts start many agents. Both go under `server.resources` in the server values file. Set them so that each server gets 4 vCPUs and 8 GiB of memory, plus 1 GiB if you use the Files API, when runs often approach 128 workflow agents at once, the per-server maximum with the default `scheduler.max_concurrent_turns`.